Raw Claude API stream event data reaches a Python Agent SDK program as a `dict[str, Any]` in a field named `event`. Next to it sit a unique event identifier (`uuid`), the session identifier (`session_id`), and `parent_tool_use_id`, whose value is always `None`. Those four fields make up the `StreamEvent` dataclass, which the SDK delivers only if `ClaudeAgentOptions` has `include_partial_messages=True`.

```python
from claude_agent_sdk.types import StreamEvent


def log_event(message: StreamEvent) -> None:
    print(message.uuid, message.session_id, message.event)
```